**Setting up a Cowork daily briefing**

A daily briefing in Cowork, the Claude workspace that connects to your tools, takes three setup steps:

1. Download Claude Desktop, or go to Claude.ai with remote sessions (check availability for your plan), and start a Cowork session.
2. Add connectors for Slack, Notion and any other tools the briefing should cover.
3. Install Claude in Chrome and add it as a connector so that Claude can access dashboards.